A public library system's developer has been copying label names out of claude.ai by hand to build an inventory of branches and the Claude projects assigned to them. The list goes stale within days.

Project tags in the Admin API (beta, header `ce-project-tags-2026-10-09`) can be read directly. A tag key is a label category, and a value is the label itself. Four `GET` endpoints sit under `https://api.anthropic.com/v1/organizations/apps`:

| Endpoint | Request |
| --- | --- |
| List Project Tag Keys | `GET /project_tag_keys` |
| Get Project Tag Key | `GET /project_tag_keys/{project_tag_key_id}` |
| List Project Tag Values | `GET /project_tag_keys/{project_tag_key_id}/values` |
| Get Project Tags | `GET /projects/{claude_project_id}/tags` |

For the inventory, the script lists the tag keys, fetches the values for the branch key, and then calls Get Project Tags once for each project.